A person whose admin controls plugins may find that a suggested plugin hasn't been made available to them. That doesn't block building a voice profile in Claude Cowork, because the opening prompt asking Claude to read sent messages and describe tone and style runs without any plugin. In the "Write in my voice" workflow, the step that can be left out in this case is adding the Productivity plugin.